**Q: With browser use on the Claude API, who runs the browser, and what can Claude call once it's connected?**

Your application does. It drives a browser that it controls and returns screenshots or page state to Claude.

On Claude's side, the browser use toolset (`browser_toolset_20260801`) supports clicks and typing along with page-aware member tools, which are the individual tools that make up the toolset. These include `read_page`, `find`, `form_input`, and `get_page_text`. Because of the page-aware tools, Claude can act on element references, meaning it can target an element on the page, in addition to pixel coordinates. Both ways of targeting are available within the same toolset.